**Back in 2025 my Playwright MCP browser kept resetting between tool calls in ChatGPT and Claude.ai. Was I doing something wrong?**

Probably not; that matched a known client behavior at the time. In September 2025 the author of the Playwright MCP server reported (microsoft/playwright-mcp#1045) that both ChatGPT and Claude.ai were closing the Model Context Protocol session after each tool call. Closing the session dropped the server's browser state. SEP-2567, the MCP proposal created on 2026-03-11, cited this report as evidence that session lifetime was unpredictable, and it noted that Claude.ai had stopped creating a session per tool call shortly before the proposal. SEP-2567's alternative is an explicit state handle, such as a `browser_id` returned by a `create_browser()` tool and passed to later calls.